**`readOnlyHint` (Claude Agent SDK tool annotation)**

`readOnlyHint` is a Boolean tool annotation, a piece of optional metadata on a custom tool in the Claude Agent SDK for TypeScript and Python. Its default is `false`. A value of `true` says the tool does not modify its environment, and it controls whether the tool can be called in parallel with other read-only tools. The hint enforces nothing: a handler that writes will still write.

```typescript
// fifth argument to tool()
{ annotations: { readOnlyHint: true } }
```